Priya maintains a scheduled script that calls the Compliance API for her company's Claude Enterprise organization, using a key created long ago. She hears that Anthropic will convert the organization's Standard and Premium seats to the single Claude Enterprise seat, and she pencils in an afternoon to generate new keys and update the script's secrets.

She can cross that task off. The Claude Enterprise seat type migration leaves Compliance API access in place, and every existing API key keeps working afterward, so her script needs no replacement credentials. The organization itself also stays the same, keeping its ID and UUID, with no new organization created. Her planning time is better spent on the things that do change on migration day: users may be unable to reach Claude during the transition, and everyone in the organization should log out and back in once it is finished.